**Three causes of `program_error`**

`program_error` ends a workflow run in Claude Managed Agents (beta) when the workflow itself, the program an agent wrote to run many agents, failed. It appears as the `error.type` of an `error` result. The workflow's code may have failed. The workflow may have broken a rule for workflows other than a limit. Or one of the run's threads failed or could not be created, and the workflow let that end the run.